**I'm new on the help desk. A user's Claude Desktop shows a "Can't reach" banner with a hostname in it. We use a corporate proxy. Where do I start?**

In Claude Desktop on 3P (third-party inference), that banner means the app could not get a response from the host it names. Behind a proxy, the usual causes are that the proxy resolved for that host is unreachable, requires a sign-in the app cannot perform, or does not allow the host.

1. Use **Copy report for IT** on the banner to capture the details.
2. Confirm that the device's OS proxy settings point at a reachable HTTP proxy. If your organization pins a proxy through a managed configuration key, check that key instead.
3. Confirm that the proxy allows the inference host.